`LanguageModelSession` is the API in Apple's Foundation Models framework that developers use for Apple's on-device model. With the beta Swift package announced on the claude.com changelog on June 9, 2026, the same `LanguageModelSession` API is also how developers call Claude. Both the on-device model and Claude therefore sit behind one API.